**We pair a Claude Opus 5.5 executor with a Claude Fable 5.1 advisor. Can I upgrade the executor to Claude Fable 5.2 now and do the advisor next sprint?**

No, both have to change together. In the advisor tool, which is in beta, the executor is the model your request runs on and the advisor is a second model with its own `model` value. A Claude Opus 5.5 executor accepts several advisors, including Claude Opus 5.5 and Claude Fable 5.1. A Claude Fable 5.2 executor accepts just two, and anything else returns a 400 error.

In the same change that moves the executor, set the advisor's `model` to `claude-fable-5-2` or `claude-mythos-5-2`. Claude Mythos 5.2 is available only to organizations verified through Anthropic's verification programs.